**High CPU, freezing and Safari/Firefox rendering trouble in Zoom web video**

Forum threads on high CPU, freezing and Safari/Firefox rendering keep raising the same advice, by the account of the Zoom plugin for Claude. One shared rendering pipeline or control is preferable to an independent renderer for each participant. Videos should be added step by step, with CPU/GPU usage measured along the way. Non-active speakers are candidates for lower-quality subscriptions. The plugin collects these recommendations under its video rendering best practices for the Zoom Video SDK for Web.